**Recognizing subdirectories in an MCP resource listing**

An entry whose `mimeType` is `"inode/directory"` marks a subdirectory when an agent lists an MCP (Model Context Protocol) directory resource through the TypeScript Agent SDK. The listing goes one level deep: only direct children appear in the `resources` array, identified by `uri` and `name`, with `mimeType` optional. A failure on the server's side to list the directory is explained in readable text in the `error` field. The tool name for this operation is `ReadMcpResourceDirTool`, and the result type is `ReadMcpResourceDirOutput`.